# How to see both overridden and inherited limits for a workspace

A workspace's limit can come from a workspace-level override or from its organization. The `anthropic_workspace_rate_limits` data source in the Anthropic Terraform provider (`anthropics/anthropic`, public beta) can show both kinds side by side.

**1. Name the workspace.** Pass its ID as `workspace_id`. No other argument is mandatory, and the entries are returned in the read-only `items` list.

**2. Turn on inherited values.** By default, each item's `limits` list contains only limiter types that have a workspace-level override. Set `include_inherited` to `true` to add the values inherited from the organization, including whole groups in which the workspace overrides nothing.

```hcl
variable "workspace_id" {
  type = string
}

data "anthropic_workspace_rate_limits" "all" {
  workspace_id      = var.workspace_id
  include_inherited = true
}

output "rate_limit_entries" {
  value = data.anthropic_workspace_rate_limits.all.items
}
```

**3. Check `source` on each limit.** This attribute tells you where `value` comes from. `workspace` means an override is stored for the workspace. `organization` means none is stored and the organization's value applies. Limits with the `organization` source are listed only when `include_inherited` is `true`.

**4. Read `value`.** This number is the workspace's value for the limiter type. It is the override when `source.type` is `workspace`, and the organization's value otherwise.

**5. Compare against `org_limit`.** This number is the organization-level value for the same limiter type, supplied for reference. For inherited limits it equals `value`. Allow for `null`, which appears when the organization has no limit configured for that limiter type.